An independent research writer has valued a software company using one method and three peers, and wants to know whether that is enough for a first report on the stock. The quality checklist of the initiating-coverage skill, found in the equity-research plugin of Anthropic's anthropics/financial-services repository, asks for more in the XLS financial model. It requires a complete DCF (discounted cash flow) model with all calculations shown, a WACC (weighted average cost of capital) calculation with all components, and a terminal value calculation. It also requires a comparable companies analysis of 5-10 companies, a precedent transactions analysis of 5-10 deals, Bull/Base/Bear scenario analysis, and two sensitivity tables. Three peers fall below the 5-10 range, so the writer needs at least two more, along with any of the other components still missing.